**Q: We removed an old identity provider connection from our Claude parent organization. I assumed the domains that used it for single sign-on would move over to our other connection. Did they?**

No. Verified domains whose single sign-on was routed through the deleted connection no longer route anywhere. To see which domains were affected, find the `org_idp_connection_deleted` activity in the Claude Compliance API activity feed (`GET /v1/compliance/activities`). This activity records that an identity provider connection was removed along with the settings that referenced it.

Its `unrouted_domains` field is an array of strings that lists those verified domains. The field is optional, so it may be missing from a given activity. Use the activity's `idp_connection_id` and `display_name` to confirm that you are reading the deletion of the right connection.